**I can edit workflows in our GitHub repo, so I assume I have all the access needed to federate it with the Claude API. Right?**

That covers only the GitHub requirement, which is a repository where you can edit workflow files and grant `id-token: write`. Workload Identity Federation (WIF) with GitHub Actions needs two more things on the Anthropic side.

One is permission to create service accounts, federation issuers and federation rules in the Claude Console for your Anthropic organization. The other is your Anthropic organization ID, which is shown on the Console's Organization page at `platform.claude.com/settings/organization`. You should also be familiar with those three WIF concepts (service accounts, issuers and rules) before starting, since the setup creates one of each.